Claude 4 and later models request multiple tools in one response by default when a task benefits from it, but the default is not always sufficient. A Claude API developer who still sees read-only commands such as `ls` issued one per turn can strengthen the system prompt. The recommended text tells Claude to favor parallel calls and to invoke every relevant tool simultaneously for independent operations. Its first two sentences are:

```text
For maximum efficiency, whenever you perform multiple independent operations, invoke all relevant tools simultaneously rather than sequentially. Prioritize calling tools in parallel whenever possible.
```

The full prompt is enclosed in `<use_parallel_tool_calls>` tags.